Only a handful of bills reach the office manager of a dental practice each day, and he thinks the script that tags them looks at his Gmail more often than it needs to. He wants it to keep running but to check half as often.

The script is the Accounting Email Listener, written in Python and part of the email-agent demo in the anthropics/claude-agent-sdk-demos repository. In its default continuous mode it checks for new accounting emails every 5 minutes. That interval is the `check_interval_minutes` argument passed to `run_continuous` in `accounting_email_listener.py`. To check every 10 minutes, he edits the call:

```python
listener.run_continuous(check_interval_minutes=10)  # Check every 10 minutes
```

The value is a number of minutes, and the change is made by editing the script itself.